**When the Compliance API can't be disabled**

If an organization has a feature that requires the Compliance API, the Compliance API can't be disabled. The Claude API's Compliance Settings report this situation with HTTP status 400, and reading the error message reveals the feature responsible. The documentation directs anyone who needs help to Anthropic support. The code that identifies this error is `compliance_api_in_use`:

```
error_code: "compliance_api_in_use"
```